**Dynamic Client Registration (DCR) and MCP servers**

Dynamic Client Registration (DCR) lets clients register with an OAuth authorization server. If the authorization server behind your Model Context Protocol (MCP) server supports DCR with an open `registration_endpoint`, anyone can register a client. Disable DCR if your clients don't depend on it. If they do, restrict registration with controls such as trusted hosts and rate limits.